"Anthropic's first AI agent" is the phrase that Anthropic applies to one of its products when introducing an on-demand technical webinar about that product's origin story. The product in question is Claude Code, which the webinar demonstrates on real-world codebases. This characterization is Anthropic's own, and it comes from the webinar page for "Claude Code Live," whose featured speakers include Boris Cherny, Head of Claude Code, and Cat Wu, Head of Product for Claude Code.